A wedding-planning platform offers Claude to venues, and its developer wrote a small checker that compares each venue's deployed roles with one hard-coded access string. The checker needs two patterns. In the CloudFormation template for a customer-held Amazon S3 bucket under Claude Platform's Enterprise Frontier Safeguards (EFS), the condition `HasUserProfileId` selects the external ID that the roles demand:

```yaml
sts:ExternalId: {"Fn::If": [HasUserProfileId, {"Fn::Sub": "anthropic-efs:${OrganizationId}:${UserProfileId}"}, {"Fn::Sub": "anthropic-efs:${OrganizationId}"}]}
```

A venue's bucket should show the longer form, ending in its user profile ID, which starts with `uprof_`. Those roles accept only calls that Anthropic makes for that one venue. The shorter form appears when `UserProfileId` was left empty, and then the roles accept calls for the platform's whole organization, which can include other venues. A bucket meant for one customer must not be deployed without the ID, and changing it later cuts off Anthropic's access to that bucket.